### Where external user data lives on beta user profiles in PHP

An external user's reference ID and onboarding time on a beta user profile belong under `external_user_details` as of Anthropic PHP SDK 1.18.0, released 2026-12-07. PHP code should read `external_user_details.reference_id` and `external_user_details.onboarded_at` for them, and should use `programs` as well. These three took the place of fields that the release dropped from the beta resource: `external_id`, `external_user_onboarded_at`, and `trust_grants` together with its type.